**`resumption_token_unusable`**

`resumption_token_unusable` is an error with HTTP status 400 from the Claude API beta Messages endpoint. It reports that the request could not continue from `resumption.token`, the token taken from a paused response. To start a new turn, the caller removes the token and the blocks it appended. On a Thread, the caller creates a new Thread instead.

```
error_code: "resumption_token_unusable"
details: BetaResumptionTokenUnusableErrorDetails
```